Beta `thinking-binding-controls-2026-08-01`, where a platform offers it, is required for the setting `thinking.block_binding.prefix_mismatch_behavior: "drop_block"`. Multi-turn code using Claude's MCP connector (beta) turns to that setting when a remote MCP server's tools may change, which Claude Opus 5.6, Claude Sonnet 5.6, Claude Fable 5.2 and Claude Mythos 5.2 count as a history edit. The setting drops the affected thinking blocks. It is meant for platforms other than the Claude API and Claude Models on Google Cloud (Anthropic managed), where beta `mcp-client-2026-09-15` pins the tool list instead.